The intermediate CA failure on a Claude Enterprise MCP tunnel shows up after the upload rather than during it. An intermediate certificate authority (CA) is accepted with no error message. If the tunnel has no other CA, each request through it then fails. The underlying problem is the type requirement: your own CA has to be a private, self-signed root, and an intermediate doesn't meet that requirement no matter how the upload went.